Aisha promoted two colleagues at her engineering consultancy to administrators by changing their directory groups, and she needs Claude to reflect who holds which seat and role. She hesitates over the refresh options because she knows that one of them might change who can sign in.

Her organization is on the Claude Enterprise plan and uses SCIM provisioning, which syncs members and groups from the identity provider. A manual sync offers a choice of members, groups, or both, and the member sync is the one that matches her goal. It updates the organization's record of which members are mapped to seats, seat tiers, and seat roles (Custom, User, Admin, Owner). Her caution is justified, because a member sync can affect members' login access to Claude. Aisha should read the preview of additions, removals, and modifications that appears before the sync applies.